Skills for Claude are sets of instructions, packaged as folders, that teach Claude specific tasks or workflows. Anthropic's "The Complete Guide to Building Skills for Claude" states their benefit this way: "skills let you teach Claude once and benefit every time." The guide contrasts this with the alternative, in which a user re-explains preferences, processes and domain expertise in every conversation.